"Is there an official list of labels I have to pick from?" asks Devon, a junior developer who has been told to mark up the prompts his team sends to Claude. He is about to paste in a quarter's worth of sales figures and does not know what to call the block.

Devon can make up the name himself. XML tags in a prompt, the angle-bracket markers that open and close around some text, can carry custom names, and the useful choice is one that describes what is inside. For sales data, `<sales_records>` fits:

```
<sales_records>
{sales_records}
</sales_records>
```

The name does work of its own. It gives Claude context about the type of data enclosed, so it is immediately clear what the block represents. Devon follows the same habit for each other block he adds, naming the tag after its content.